**I'm writing a validator for the Claude API call that deletes an org webhook. What identifies the thing being deleted, and are there limits on it?**

The Delete Organization Webhook Endpoint method has a single path parameter, `webhook_endpoint_id`. It is a string holding the ID of the webhook endpoint you want to delete, and its maximum length is 2048. It goes at the end of the URL:

```
DELETE /v1/organizations/webhooks/{webhook_endpoint_id}
```

Your validator can therefore check that the value is a string no longer than 2048. Since organization webhook endpoints are in beta, have it also confirm that the `anthropic-beta: webhooks-2026-10-07` header is present, because the call returns `404` without it.